**Q: I've built an MCP App with a table in it. Can Claude change which rows are selected once it's on screen?**

App tools are designed for that. In an MCP App, which is interactive UI rendered by your MCP server inside a Claude conversation, you can register tools in the app's UI itself. Claude can then call them to alter what the app displays, such as the selected rows or a list on screen.

Check two requirements first. App tools need a connector backed by a remote server, which means the MCP Apps example servers that Claude Desktop runs locally won't do for testing them. Access also varies: some organizations don't have app tools, so verify that yours does before you rely on them.